**SDK objects fill in the fixed value; plain arrays and hashes do not**

Building a beta Managed Agents request from SDK classes gets shorter on Claude API version `2026-10-21`, while building it from plain data stays the same. In Ruby SDK v2, `Anthropic::Beta::Sessions::BetaManagedAgentsTextBlock.new(text: "Hello Claude!")` is complete, because the instance defaults the required single-value field. In PHP, `with()` has stopped taking that field altogether. A PHP array or a Ruby hash was not changed by the upgrade, and each one must go on stating the field, which is `type`.